**Q: Moving our web-scraping agent from the Anthropic managed Google Cloud offering to the Google managed one. It runs Claude Mythos 5.2 with the Python browser toolset. Will I have to downgrade the model?**

You won't. For the browser and computer use SDK toolsets, the beta Python and TypeScript classes that let Claude operate a browser or desktop, Claude Models on Google Cloud (Anthropic managed) and Claude Models on Google Cloud (Google managed) have identical model support. Both list the Claude API's 14 models through the Messages API: Claude Fable 5.2, 5.1 and 5, Claude Mythos 5.2, 5.1 and 5, Claude Opus 5.6, 5.5, 5 and 4.8, Claude Sonnet 5.6, 5.5 and 5, and Claude Haiku 5.5. Claude Mythos 5.2 stays supported after the move, and the status remains beta.